A data analyst has been asked to load a panel of designed miniproteins into a notebook and sort them, and needs to know the table's layout in advance. A run of Anthropic's Binder Gauntlet workflow writes `designs.csv`, with one row per design. Its columns begin:

```
id, sequence, length, generator, site
```

After these comes a `<predictor>_interface_confidence` column for each structure predictor used, followed by `pose_agreement`, `cluster` and `notes`. The `pose_agreement` value is the DockQ between the design model and each predictor's refold of the complex, or the mean of those values. The `cluster` column carries the design's structural-cluster label. When sorting, she should bear in mind that the guide describes interface scores as predictor confidence in a modelled interface, and that a good report does not rank designs by "affinity".